**I work on decks for hours at a stretch. Will my Claude for PowerPoint chat eventually fill up and force me to start over?**

The add-in manages long sessions for you through auto-compaction. When a conversation in Claude for PowerPoint grows long, it is automatically compacted into a new conversation so that it avoids running out of context. Because of this, a single conversation can span an entire workflow. Your use of the add-in is still subject to the usage limits of your Claude account. The support article "Understanding usage and length limits" covers the topic in more depth.